Claude was answering in a Slack thread and then went silent on follow-up messages. One cause worth checking is the emoji under its replies, because Claude Tag mutes a thread when someone reacts to one of its replies with 👎. This often surprises people. To get Claude Tag working in the thread again, mention @Claude and include an actual request in the message.